**Building an image that serves one session and exits**

A sandbox launched by a spawn script (your per-session launch script) for self-hosted Claude Managed Agents (beta) lives for one session: it reads the details from environment variables, does the work, and exits. To get that behavior, pick a base image that provides `/bin/bash` and install the `ant` CLI in it, the only step of the build that uses `curl`. End the Dockerfile by making `/workspace` the working directory and a volume, and `ant beta:worker run` the entrypoint:

```dockerfile
WORKDIR /workspace
VOLUME /workspace
ENTRYPOINT ["ant", "beta:worker", "run"]
```